A purchasing manager at a furniture wholesaler watches purchase orders take far longer to clear than anyone thinks they should, and she wants an assistant that can examine the procedure and suggest fixes. The process-optimization skill is written for that job. It belongs to the Operations plugin in Anthropic's GitHub repository anthropics/knowledge-work-plugins, where its instructions for Claude sit in `operations/skills/process-optimization/SKILL.md`. Its purpose is to analyze existing business processes and recommend improvements.

The Operations plugin is designed primarily for Cowork, Anthropic's agentic desktop application, and it also works in Claude Code. She can install it with two commands:

```bash
claude plugin marketplace add anthropics/knowledge-work-plugins
claude plugin install operations@knowledge-work-plugins
```

With the plugin installed, she describes the slow purchase order process that she wants to fix, which is one of the situations that triggers the skill.